While maintaining tooling for a university research lab, Lucía finds the ID of one federated identity entry in a teammate's notes. She wants to look at that entry alone and then change it, and her first guess is that the change needs a PUT or PATCH request.

The entry is a federation issuer, and the Claude API's beta organization reference gives it one path with two methods:

```
GET  /v1/organizations/federation_issuers/{federation_issuer_id}
POST /v1/organizations/federation_issuers/{federation_issuer_id}
```

Get Federation Issuer is the **GET** call. Update Federation Issuer is the **POST** call on the same path, so her guess was wrong. Lucía puts the ID from the notes in place of `{federation_issuer_id}`. Reading and updating both require an OAuth access token with the `org:admin` scope, obtained from `ant auth login --scope org:admin` or a workload identity federation rule; Admin API keys are not accepted.